**Q: To attach a Claude Tag Bundle to one channel, I just copy the channel ID out of Slack and send that, right?**

Slack's own `channel_id` is the wrong value here. The Attach Bundle endpoint of the beta Claude Tag API, `POST /v1/organizations/claude_tag/bundles/{bundle_id}/targets`, expects `slack_channel_id` to be the channel object's `id`, a string of 8 to 64 characters that starts with `slch_`. Pair it with `type: "slack_channel"` in the request body:

```json
{
  "slack_channel_id": "slch_01SvpyRQK3nN6eH9uhRA7n1q",
  "type": "slack_channel"
}
```

If the identifier you have doesn't begin with `slch_`, it isn't the one this field takes. A Bundle attached this way can be used in that channel only, and the channel must already be set up.